Step 5 of the `termination-review` skill in Anthropic's employment-legal plugin is a documentation check, aimed especially at performance terminations. Claude asks whether a paper trail exists, such as written warnings, a PIP (performance improvement plan) or feedback documents, and whether it tells a consistent story. It also looks for anything in writing that contradicts the stated reason, such as a recent positive review, bonus or promotion. The step ends with the "why now" question, whose answer the skill says should be documented.